**A goal that can never be satisfied**

A failed entry in the Claude Code transcript, with a reason attached and no goal active afterward, shows that the model checking your `/goal` condition concluded it could never hold. Claude Code removed the goal automatically, and you have nothing left to clear yourself. The recorded reason tells you why the evaluator reached that conclusion. Among the three possible verdicts, this outcome corresponds to the one called "impossible".